**Q: Every Claude Tag token carries a Slack channel ID, so a channel mapping in my gateway should always have something to match. True?**

That belief is mistaken. The `slack_channel_id` claim appears in a Claude Tag identity token only when Claude is acting in one Slack channel. A token issued for a workspace-wide request has no such claim.

This matters in the Claude Tag custom gateway sample (anthropics/claude-tag-wif-gateway-sample), where the optional `channel_principals` mapping is keyed on `slack_channel_id`. A workspace-wide token matches no `channel_principals` entry at all. The sample's other mappings, `principals` and `organization_principals`, work from the token subject, and its README prefers them because a channel mapping checks neither the agent nor the organization.